**The full literacy block in `k12-lesson-plan-creation`**

The full literacy block is a 60–80 minute K–2 format that the Claude for Teachers skill `k12-lesson-plan-creation` reserves for teachers who ask for their whole block. Its typical arc is:

1. Phonological Awareness (oral only, no print)
2. Phonics (explicit phoneme-grapheme mapping; real and nonsense words)
3. Decodable Practice
4. Read-Aloud (complex, content-rich text; nonfiction at least half the time)
5. Vocabulary & Discussion (2 Tier 2 words)
6. Shared Writing (co-construct 1–2 sentences)
7. Exit Ticket (one word-reading item and one word-spelling item on the target pattern)